Whatever Claude Platform's legacy usage report can filter on, it can also break results down by. That list has seven entries: speed, data residency, context window, service tier, model, workspace and API key. A Claude Console organization wanting speed and model in the same breakdown names both dimensions when it calls `/v1/organizations/usage_report/messages` in the Usage and Cost API:

```text
group_by[]=speed&group_by[]=model
```

Values like `speed`, `model` and `inference_geo` are passed through this repeatable query parameter, `group_by[]`.